Trigger for Action, part 2 of the Rebalance Rationale Memo template in Anthropic's Claude for Financial Advisors plugin, offers five checkboxes (IPS is the investment policy statement):

```
- [ ] Allocation drift beyond IPS bands
- [ ] Cash to deploy / withdrawal to fund
- [ ] Tax-loss harvesting opportunity
- [ ] Model change / strategy update
- [ ] Client-directed request
```

A Details line below them records what drifted, by how much, and why, for example market movement or flows.